No separate training doc is needed when a workflow carries its own instructions and teaches the process while running it. One revenue team gets there in three stages: it drags raw material like screenshots, CSVs, and text files into Claude Code, checks that the output is valid, and only then packages the process as a skill in a shared GitHub repo. Anthropic's case study describes this as the method behind every Claude Code workflow at OpusClip.